Jamal, a construction project manager, built an add-on that turns site notes into weekly reports. Word spread, and he now shares it with one colleague after another. He would like it listed somewhere the whole company can find it.

On Claude Team and Enterprise plans, a member can publish a plugin they made to the organization's library by selecting **Publish to org** on the plugin's page. Owners decide whether that is allowed and whether each request waits for approval, through the **Publishing** setting under **Policy** in **Organization settings**.

With **Requires review**, nothing reaches other members until a reviewer approves Jamal's request. With **Open**, he publishes without review, and where the organization scans what members publish, the plugin goes live after the security scan passes. With **Off**, **Publish to org** doesn't appear for members.